**Q: With structured outputs on, the response always comes back matching my schema, right? I skip error handling there.**

Add the handling if you call Claude Opus 5.6 or Claude Sonnet 5.6. On those two models, a Claude API response that uses structured outputs can stop with `schema_enforcement_failed`. Strict tools are covered too: a request that uses them can stop the same way.

This is one of the changes that came with Claude Opus 5.6, and Claude Sonnet 5.6 shares it, so code carried over from Claude Opus 5.5 or Claude Sonnet 5.5 may have no branch for it. Check how the response stopped before passing the output to your parser, and give `schema_enforcement_failed` its own path.